**Q: Dependencies for the earnings-analysis skill? Anything I can go without?**

Two things are required and one is optional. The earnings-analysis skill, part of the earnings-reviewer agent plugin in Anthropic's financial-services repository, requires Python with matplotlib, pandas and seaborn, which it uses for chart generation. It also requires the DOCX skill, which it uses to create the report. The one you can go without is the XLS skill for model updates: it is listed as optional and is not required for earnings updates, the 8-12 page reports on quarterly results that this skill produces.